Turning MCP servers on or off, reconnecting to one, and handling its OAuth authentication became possible inside VS Code, with no trip to the terminal, when Claude Code 2.1.70 shipped on March 6, 2026. The route was a native server management dialog that `/mcp` opened from the chat panel. Giving feedback on a plan also got a new path: comments on a full markdown document view of that plan. To find all Claude Code sessions in one list and open them as full editors, users could select the new spark icon in the activity bar.